# How to Install Claude for Healthcare

Claude for Healthcare is the `healthcare` plugin in the GitHub repository anthropics/healthcare. It is provided under Anthropic's terms of service. These steps follow its README.

**Step 1. Add the marketplace.**

```bash
/plugin marketplace add anthropics/healthcare
```

**Step 2. Install the plugin.**

```bash
/plugin install healthcare@healthcare
```

**Step 3. Know which hosted servers are connected.** The plugin's hosted MCP (Model Context Protocol) servers need no setup of their own. Their addresses are:

| Server | URL |
|---|---|
| CMS Coverage | https://hcls.mcp.claude.com/cms_coverage/mcp |
| ICD10 Codes | https://hcls.mcp.claude.com/icd10_codes/mcp |
| NPI Registry | https://hcls.mcp.claude.com/npi_registry/mcp |
| Clinical Trials | https://hcls.mcp.claude.com/clinical_trials/mcp |
| PubMed | https://pubmed.mcp.claude.com/mcp |

Four of them share the host `hcls.mcp.claude.com`, while PubMed uses `pubmed.mcp.claude.com`.

**Step 4. If you used v1, switch names.** In v1, Claude for Healthcare was offered as per-skill and per-server plugins: `prior-auth-review`, `fhir-developer`, `clinical-trial-protocol`, `cms-coverage`, `icd10-codes`, `npi-registry` and `pubmed`. Those names can still be installed, but they are deprecated aliases, and each one resolves into the single `healthcare` plugin. The README warns that the aliases will be removed in a future release and tells users to move to `healthcare@healthcare`, the name used in step 2.